Timing decides which status-line feature a Claude app needs. If the quiet stretch is a run of tool calls and the user should learn what each step turned up, the app wants notes placed between those calls: progress updates, shown on the Messages API through the beta setting `thinking.display: "updates"` with `thinking-display-updates-2026-08-18`, on models such as Claude Fable 5.2. If the quiet stretch is the period while Claude is thinking, the feature to pick is thinking titles.